Yuki has just switched on protection against risky cloud calls and wants proof that it took effect before she tells her team. She runs Claude Code's self-hosted Agent Proxy and set `SELF_HOSTED_AGENT_PROXY_BLOCK_DANGEROUS_CLOUD_CALLS`, the environment variable that adds best-effort blocks on sessions' calls made as the proxy's AWS or Google Cloud identity.

Turning the blocks on takes two actions: setting the variable and restarting the proxy. The proof is in the proxy's log, which should then have an `agent_proxy_dangerous_cloud_calls_blocked` line showing the value she set, such as `secrets,credentials`.

If no such line appears, the blocks are off even though the variable is set. In that case Yuki updates the proxy and looks for the line again.